Missing `enforcement_status` and `enforcement_actions` fields on a Claude API user profile, or a `400` when filtering the profile list with `enforcement_status[]`, can both come from the request's `anthropic-beta` header. Look there for `user-profiles-2026-09-04` or an older user profiles beta value. Either one causes responses to omit those two fields about restrictions and bans and makes the filter fail. Once that beta is dropped from the header, the fields appear.